# Troubleshooting: a workspace's spans are not reaching an OpenTelemetry endpoint

**Applies to:** Claude API telemetry destinations (beta organization endpoints).

**Symptom.** Your organization has a telemetry destination, meaning an OTLP/HTTP endpoint that the Claude API delivers spans to, but spans from a particular workspace are missing at the receiving end.

**Where to start.** `GET /v1/organizations/telemetry_destinations/{destination_id}` returns how the destination is configured, what state it is in, and how its latest deliveries went. On the Claude API directly:

```bash
curl https://api.anthropic.com/v1/organizations/telemetry_destinations/$DESTINATION_ID \
    -H 'anthropic-version: 2026-10-21' \
    -H "Authorization: Bearer $ANTHROPIC_API_KEY"
```

**Check 1: Is the destination still enabled?** The API itself can disable a destination, so one that worked earlier may no longer be active. Look at the `state` field. An enabled destination shows `{"type": "enabled"}`.

**Check 2: Does it cover the workspace?** A destination is owned by the organization, and a workspace's spans are routed to every enabled destination whose coverage includes that workspace. Both conditions matter: the destination has to be enabled, and the workspace has to fall within its coverage, which the `workspaces` field shows.

**Check 3: What happened on recent deliveries?** Open `delivery_health.traces`. This is its shape, with placeholder values:

```json
{
  "last_error": "last_error",
  "last_error_at": "2019-12-27T18:11:19.117Z",
  "last_success_at": "2019-12-27T18:11:19.117Z"
}
```

Read `last_error` for the error, then compare `last_error_at` with `last_success_at` to see whether the failure or the success came later.